**Q: I'm new to the Code tab in Claude Desktop. During a cloud session, Claude offered me an extra task with a button to start it. What is that, and where would it run?**

That is a side-task suggestion. Claude Desktop v1.40609.0 (2026-08-27) added side-task suggestions to Code cloud sessions, letting Claude propose follow-up tasks. You decide whether to start one, and it takes a single click. The release offered three places to run a suggested task: on your own machine, in the cloud, or in the same session you are already working in. So a suggestion made in a cloud session doesn't have to stay in the cloud.